**Retiring an outdated price tool whose maker is gone**

At a print shop on a Claude Team plan, staff keep quoting from an old price estimator that a former employee built in Claude and shared with the whole company. The manager wants it withdrawn, but its creator left months ago.

An Owner or Primary Owner can handle this on Team and Enterprise plans, since artifacts shared with an organization stay shared after their creator leaves. The steps are:

1. Open Organization settings > Artifacts.
2. Find the artifact by name under Published artifacts.
3. From its menu, choose "Stop sharing with [organization name]" or "Delete."

If the estimator doesn't appear in that list, it may be a legacy artifact, the kind that shows "Publish" or "Share & copy link" instead of "Share." Legacy artifacts aren't listed under Published artifacts, and only their creator can unshare them.